A QA engineer receives a ticket claiming that the team's Agent SDK service no longer runs startup commands from the folders that users hand it. He wants visible proof before closing it.

A small experiment gives him that. He creates a test directory whose `.claude/settings.json` has a `SessionStart` hook, a command run when the session begins, that writes a file. He points the `cwd` option at this directory and runs a query with these TypeScript options:

```typescript
options: {
  cwd: "/path/to/untrusted-project",
  settingSources: ["user"],
},
```

The file doesn't appear, which shows that the session skipped the directory's hook. He then removes the `settingSources` option and runs the query again, and this time the file appears. In Python the same test uses `setting_sources=["user"]`.